Rotate Tunnel Token is an endpoint of the Tunnels API, a research preview within the Claude API. It is called as `POST /v1/tunnels/{tunnel_id}/rotate_token`. The call rotates the connector token of the tunnel named in the path and responds with a fresh token value. Like every Tunnels API request, it needs the `anthropic-beta: mcp-tunnels-2026-06-22` header, and the API may change without a deprecation period.

```
POST /v1/tunnels/{tunnel_id}/rotate_token
```